After many latency changes have been tested on a Claude API workload, a pair of winners is named instead of a single one. One is the best setup that costs no more than today's, and the other is the best setup that stays inside the cost limit. To learn what each kept change contributed, every one is taken out a single time. These steps are the choosing and removal stages of the measured latency search.